Fourteen model IDs work with async tools in Claude Managed Agents, the beta feature that lets an agent continue during tool calls:

- `claude-fable-5-2`, `claude-fable-5-1`, `claude-fable-5`
- `claude-mythos-5-2`, `claude-mythos-5-1`, `claude-mythos-5`
- `claude-opus-5-6`, `claude-opus-5-5`, `claude-opus-5`, `claude-opus-4-8`
- `claude-sonnet-5-6`, `claude-sonnet-5-5`, `claude-sonnet-5`
- `claude-haiku-5-5`

The three Claude Mythos models are listed for the Claude API and for Claude Models on Google Cloud (Anthropic managed). Claude Platform on AWS does not list them.